"If Claude changes something in our app, whose name is it acting under?" Helen asked. She edits a local history journal whose submissions are tracked in an Internet Computer (ICP) app, and she wanted that settled before letting Claude update any entries.

ICP MCP, the Internet Computer integration listed on the Claude marketplace, answers this with Internet Identity. In the listing's words, "Internet Identity lets Claude act on your behalf using your app-specific identity." For Helen, that means Claude would act for her, using the identity that she has for the submissions app in particular.

Having that identity is only part of what she needs. The listing also states that existing apps must explicitly enable agent access. Because the journal's tracker already exists, Helen's next step is to ask whoever maintains it whether agent access has been enabled.